**Is there a separate Python package for each cloud?**

*We may run Claude on several cloud platforms. I assumed each one ships its own client library that I'd import separately. Which packages should I hunt for?*

Just `anthropic`. The base package of the Anthropic Python SDK contains all six platform client classes, and each is imported with `from anthropic import ...`. What differs is the extra dependencies, installed as pip extras:

- `AnthropicVertex`: `pip install "anthropic[vertex]"`
- `AnthropicBedrockMantle`: `pip install "anthropic[bedrock]"`
- `AnthropicBedrock`: `pip install "anthropic[bedrock]"`
- `AnthropicAWS` (beta): `pip install "anthropic[aws]"`
- `AnthropicGoogleCloud` (beta): `pip install "anthropic[google_cloud]"`
- `AnthropicFoundry`: nothing extra

`AnthropicFoundry`, the client for Microsoft Foundry, is the only one of the six without extra dependencies. For it, `pip install anthropic` followed by `from anthropic import AnthropicFoundry` is enough.